**Web search, web fetch, and browser use: three routes to the web**

Web search, web fetch, and browser use are the Claude API tools for web content. Web search is a server tool that finds information beyond Claude's knowledge cutoff and cites its sources. Web fetch, also a server tool, retrieves the full content of specified webpages and PDF documents. Neither needs handler code in your application. Browser use is different: it is a client tool that navigates, reads, and interacts with webpages in your own browser environment, and your application runs its calls.